A customer-support platform has two Anthropic organizations: an older one used for prototypes and a newer one where it created user profiles for its business customers. While arranging for Claude requests on Amazon Bedrock to go unstored, the developer has to connect an AWS account to one of them and figures a wrong pick can be reversed.

The developer can't reverse it alone, because a company can't unlink an AWS account by itself. For zero data retention (ZDR) for end customers on Amazon Bedrock, the right choice is the organization on the Claude API that holds the user profiles, here the newer one. User profile IDs are what the platform sends on requests for the end customers it offers ZDR to.

One case follows another route. If the user profiles live on Claude Platform on AWS, the developer asks the Anthropic account team how to get ZDR.